**What `AllowAnthropicCMEKCrypto` grants**

`AllowAnthropicCMEKCrypto` is a statement in the AWS KMS key policy for a customer-managed encryption key (CMEK) on Claude Platform. In its workspace-limited form it allows two actions, `kms:Encrypt` and `kms:Decrypt`, and names one principal, the role `arn:aws:iam::915198916910:role/anthropic-cmek-client-us`. Its resource is `"*"`. These fields, shown without the statement's `Sid` and `Condition`, are:

```json
"Effect": "Allow",
"Principal": {
  "AWS": "arn:aws:iam::915198916910:role/anthropic-cmek-client-us"
},
"Action": ["kms:Encrypt", "kms:Decrypt"],
"Resource": "*"
```